The `anthropic` gem is the Anthropic Ruby SDK. To call Claude on Amazon Bedrock's `bedrock-runtime` endpoint, the Gemfile lists it with the constraint `~> 1.0` and adds the `aws-sdk-bedrockruntime` gem next to it:

```ruby
# Gemfile
gem "anthropic", "~> 1.0"
gem "aws-sdk-bedrockruntime"
```

A third line, `gem "aws-sdk-bedrock"`, brings in AWS's Bedrock client, which Anthropic's example for listing available models uses.